**Q: To keep my Claude fallback list short, can I set a field once in entry one and let entries two and three inherit it?**

A: No. In the client-side refusal fallback middleware (beta) of the Claude SDKs, entries never build on each other. Each retry starts from your original request and applies exactly one entry. Take this list:

```json
[
  {"model": "claude-opus-5", "speed": null},
  {"model": "claude-sonnet-5-5"}
]
```

The first retry drops `speed`. If that model refuses too, the second retry is the original request plus the second entry alone, so it carries whatever `speed` the original request had. A setting that several fallback models need must be repeated in each of their entries, or placed on the request itself.